Marta coordinates volunteers for a food bank. Every week she asks Claude for a table in chat, copies it into a file, emails it to two colleagues, and then merges their conflicting versions by hand.

Claude Sheets removes that loop. It is a spreadsheet built into Claude: Marta asks for a tracker, budget, or model, and Claude builds a working sheet. She, her teammates, and Claude edit the same cells at the same time, so there is one copy to maintain. Each sheet is an artifact and is saved in the Artifacts tab, where she can open it again later.

Claude Sheets is in beta on Pro, Max, Ultra, Team, and Enterprise plans and covers common spreadsheet work. A sheet can hold over 500,000 filled cells, far more than her volunteer roster needs.